Domain allowlists and denylists for a sandboxed process are enforced by two kinds of proxy on the host: a SOCKS5 proxy for TCP traffic other than HTTP/HTTPS, and an HTTP proxy for HTTP/HTTPS. Nothing is reachable until a domain is explicitly allowed, so an `allowedDomains` list left empty cuts off the network completely. This deny-by-default, allow-only pattern is how network isolation works in Anthropic Sandbox Runtime (`srt`).